**Q: Our designer wants a resizable video area and one of our own buttons in the toolbar of an embedded Zoom meeting. Where does that kind of tweak go in the web Meeting SDK?**

It goes in the `customize` option of `client.init()` in Component View, the embeddable integration of the Zoom Meeting SDK for Web. The zoom-meeting-sdk-web skill in the partner-built Zoom plugin shows three parts: `video`, `meetingInfo` and `toolbar`.

```javascript
customize: {
  video: {
    isResizable: true,
    viewSizes: { default: { width, height } }
  },
  meetingInfo: ['topic', 'host', 'mn', 'pwd', 'telPwd', 'invite', 'participant', 'dc', 'enctype'],
  toolbar: {
    buttons: [
      {
        text: 'Custom Button',
        className: 'custom-btn',
        onClick: () => {
          console.log('Custom button clicked');
        }
      }
    ]
  }
}
```

Set `isResizable` for the video area and give default dimensions in `viewSizes`. Each entry in `toolbar.buttons` has `text`, `className` and `onClick`.